Refusal is a side-channel metric in an eval of a Claude app, meaning something the runner can log on each case besides output quality. It records whether the model refused. Two related metrics sit on the same menu. One notes whether the response hit `max_tokens`. The other is format adherence, which applies only when the app produces structured output and records whether that output kept to the format.